**I remember getting a blank screen or "Raw mode is not supported" when another program launched `claude`. Now I get a keyboard message instead. What changed?**

The Claude Code version did. Before v2.1.287, running `claude` without `-p` when it had no terminal to read keystrokes from didn't print `Claude Code can't read the keyboard here`. Claude Code started the interactive interface, then either displayed nothing or failed with an error containing `Raw mode is not supported`.

From v2.1.287, Windows prints the keyboard message and exits with code 1, while macOS and Linux show it only when `/dev/tty` can't be opened. Run `claude` directly in a terminal, or add `-p` for a non-interactive reply. Seeing `Raw mode is not supported` during `claude install` is a separate installation issue.